How an organization can split its cost depends on what kind of organization it is. In Claude Console, the breakdown to use is by workspace, through the Usage and Cost Analytics API. Splitting by claude.ai project, or by a label on a project such as a cost code, is reserved for Claude Enterprise organizations. That second option is the same API's beta reporting by project and project tag.